# Code review: a `.worktreeinclude` file for Claude Code

**Context.** Claude Code sessions started in new worktrees couldn't find `.env`. A worktree is a fresh checkout, so untracked files from the main repository are absent. The author added `.worktreeinclude` to the project root, the file that tells Claude Code what to copy when it creates a worktree.

```text
.env
.env.local
config/secrets.json
package.json
**/config.json
**/.claude/skills/*.md
```

In this repository, `.env`, `.env.local` and `config/secrets.json` are gitignored, `vendor/` and `.claude/` are each gitignored as a whole, and `package.json` is tracked.

**Lines 1 to 3: approved.** The file uses `.gitignore` syntax with one pattern per line. These lines bring two env files and a secrets config into each new worktree.

**`package.json`: remove.** Copying requires a file to match a pattern and also be gitignored. A tracked file is never duplicated, so this line does nothing.

**`**/config.json`: change.** The intent is to pick up configs inside `vendor/`. For a pattern beginning with `**/`, Claude Code copies out of a wholly ignored directory only when the directory itself matches the pattern, or when the first name after `**/` is among the names in the directory's path. Neither holds for `vendor/`. Name the directory instead: `vendor/**/config.json`.

**`**/.claude/skills/*.md`: approved, with a version note.** The first name after `**/` is `.claude`, which is in the ignored directory's path, so matching files are copied. Before v2.1.239, Claude Code copied from a wholly ignored directory for a `**/` pattern only when the directory itself matched the pattern.

**Suggested result:**

```text
.env
.env.local
config/secrets.json
vendor/**/config.json
**/.claude/skills/*.md
```